Templates enter Claude Managed Agents onboarding in two ways. During the interview, after the user has described the job, a template that fits is offered once before the flow continues. A user who already knows which template to use can ask for it at the start by adding its quickstart name to the `/claude-api managed-agents-onboard` command, as in:

```
/claude-api managed-agents-onboard deep-researcher
```